**Q: One of our AWS accounts is no longer connected to our org in the Verification Portal. Does Anthropic's API log when that sort of disconnect happens?**

Yes. Look in the Compliance API activity feed (`GET /v1/compliance/activities`) for the type `verification_portal_account_unlinked`. It is recorded when an account that had been linked in the Verification Portal is unlinked from the organization.

To find your account, match on `account_id`. For this activity it holds an AWS account ID, a Google Cloud project number, or a user profile ID such as `"uprof_01HX..."`, depending on what was unlinked. The `actor` field and the optional `created_at` field come with it.

```bash
curl https://api.anthropic.com/v1/compliance/activities \
    -H 'anthropic-version: 2026-10-21' \
    -H "Authorization: Bearer $ANTHROPIC_COMPLIANCE_API_KEY"
```

A page can hold fewer than `limit` activities while `has_more` is `true`, so keep paging until `has_more` is `false`.